**I'm fairly new to programming and command-line installers make me nervous. What's the simplest way to get Claude Code running?**

Download Claude Desktop, sign in with your plan, and open the "Code" tab. Claude Code, Anthropic's coding agent that reads your repo, edits files and runs commands, is built into Claude Desktop, so there is nothing else to install. It is included with paid Claude plans.

Terminal installers exist too, for macOS, Linux and Windows, along with Homebrew and WinGet packages, but you don't need any of them to use the "Code" tab. The Claude Desktop route is the easiest one, and it takes three steps: download the app, sign in, open the tab.